**Q: Last month's eval runs on Claude Sonnet 5.5 logged a few 400s about thinking blocks not matching the conversation. Still usable as the control?**

Not as a clean one. In the three-arm protocol for validating a preserved-thinking migration on the Claude API, the control is Arm 1: your harness as it stands today, represented by the eval's existing score with no new run. That score is a clean baseline only if the runs behind it got no 400 errors from the prefix check, in which the API compares each replayed `thinking` block's `signature` with the system prompt, tools and earlier messages you sent. Your runs hit that error, so they miss the condition. It matters because Arm 3, the fixed harness, passes only with a score within noise of Arm 1.